The Dockerfile in the Zoom plugin's Linux transcription bot guide (anthropics/knowledge-work-plugins) builds the container for a Zoom Meeting SDK bot on `ubuntu:22.04`. One `apt-get` step installs the build tools `build-essential` and `cmake`, eight X11/XCB libraries, the GLib and libcurl development packages, and PulseAudio along with its utilities package.

```dockerfile
FROM ubuntu:22.04

# Install dependencies
RUN apt-get update && apt-get install -y \
    build-essential cmake \
    libx11-xcb1 libxcb-xfixes0 libxcb-shape0 libxcb-shm0 \
    libxcb-randr0 libxcb-image0 libxcb-keysyms1 libxcb-xtest0 \
    libglib2.0-dev libcurl4-openssl-dev \
    pulseaudio pulseaudio-utils
```